To answer shoppers quickly, J.Crew's AI stylist Style Advisor, launched on JCrew.com on November 12, 2026, splits every conversation between two Anthropic models. Quick, focused tasks go to Claude Haiku 5.5. The stylist's role, which means deciding each step of the response, belongs to Claude Sonnet 5.5.